Screen recordings for a programming course need a calm terminal, and Hana, who teaches the course, finds the small moving extras in Claude Code distracting: tips beside the spinner, a busy mark in the tab title, a progress bar and playful words while it works.

Claude Code 2.1.333 made these parts switchable. The terminal progress bar, `/radio`, spinner tips and the tab title's busy mark became built-in plugins, and the progress bar now follows the tab's busy status. In the same release, the spinner words and the words shown at the end of a turn became a built-in mod. All of them can be turned off in `/plugin`, so Hana runs that command before recording and switches off the ones she doesn't want on screen.